**Q: What does claude-for-legal's quick triage skill check when someone says "the model just decides automatically" or "it's AI-generated content"?**

Each phrase has an entry in the trap table of the `is-this-a-problem` skill, in the product-legal plugin of Anthropic's anthropics/claude-for-legal repository. On the first, the skill notes that automated decision-making without human review is regulated in some jurisdictions. It has Claude ask who is affected, whether a human is in the loop and where the affected users are, then research the rules for those users' jurisdictions. On the second, it says that output IP and disclosure duties vary by jurisdiction and vendor terms. Claude is to ask about the content type, whether the vendor's ToS (terms of service) addresses output ownership and who the audience is, and to route the matter for research.